**Troubleshooting: `The block is bound to a different conversation`**

**Symptom.** A Claude API request to Claude Fable 5.2 or Claude Mythos 5.2 returns a 400 error, and the message says `The block is bound to a different conversation`.

**Cause.** The request failed the prefix check. For a thinking block that you send back, the API tests whether anything ahead of it has changed since the model produced it. On these two models, an edit to an earlier turn invalidates the thinking blocks that come after it.

**Where to look.** The check covers three parts of the request, so compare each with what you sent earlier in the conversation:

1. The `system` prompt.
2. The `tools`.
3. Every message that precedes the thinking block.

**Temporary workaround (beta).** The API can discard the affected thinking blocks and carry on without the error. Send the `thinking-binding-controls-2026-08-01` beta header and include this setting in the request:

```json
{
  "thinking": {
    "block_binding": {
      "prefix_mismatch_behavior": "drop_block"
    }
  }
}
```

Under this setting, the response carries a top-level `input_transformations` array with an entry for each block that was dropped. Reading that array tells you which blocks your edit cost you.

**Permanent fix.** Find the code that makes the edit and remove the edit. The `"drop_block"` value is meant as a stopgap for the time that repair takes, because dropping thinking blocks can raise the number of output tokens on Claude Fable 5.2 and Claude Mythos 5.2.